Paid ads call for one of two connectors when working with Windsor.ai in Claude: Windsor.ai for Paid Media or the main Windsor.ai connector. A user needs one of them because the organic-focused option in the Claude marketplace, Windsor.ai for Social Media, links social sources and nothing else, a restriction that its listing says keeps the tools on task.